The Virtual Claude Code Workshop, presented by Anthropic with Tenex, is set up so that attendees leave with tooling instead of a pile of notes. Each participant walks out with a CLAUDE.md file and a skill that they wrote themselves. Both are checked into git and are ready to drop into the attendee's own repository.